At a real estate brokerage, Sam is building a directory page and needs two things from Zoom's appointment system: the list of teams and the record for one particular agent.

The Scheduler reference in the Zoom plugin, a partner-built Claude plugin in anthropics/knowledge-work-plugins, shows one operation for each need in the Zoom Scheduler API:

```
GET /scheduler/teams            Listteam
GET /scheduler/users/{userId}   get_user
```

The team tag's single operation, summarized as "List team", uses the plural path `/scheduler/teams` and the operation ID `Listteam`. The users tag's single operation, "Get user", requires a `{userId}` in the path. Both are GET requests, and the inventory lists nothing else under either tag. Sam appends each path to `https://api.zoom.us/v2` and checks the API Hub operation pages for the exact scopes.